**Q: I set up my first hook in Claude Code and I honestly can't tell whether it succeeded. Is there somewhere I can look?**

Press `Ctrl+O` to open the transcript view, which is where a hook's outcome appears. For a successful run, look for any `systemMessage` text that your hook returned, keeping in mind that only some events show it. If you have a `Stop` hook that returns an `additionalContext` field, look for a line reading `Stop hook says`. To confirm that the hook ran, check for the effect it was meant to have. With a formatting hook, for instance, see whether the file was reformatted.